**Why does outreach-composer single out contacts marked "inferred"? They're on my list like everyone else.**

The concern is bounced email. The outreach-composer skill, in Anthropic's small-business plugin, tells Claude never to send to a contact marked "inferred" without flagging it separately. According to the skill, bounces at volume damage the owner's sending domain for months. The harm also goes beyond prospecting, because that damage reaches the owner's real customer mail. The rule does not forbid those contacts outright. It requires that they be called out apart from the rest of the batch, and the usual condition still applies: nothing is sent without the owner's explicit yes for that specific batch.